The `/privacy-legal:customize` skill in Anthropic's claude-for-legal repository directs Claude to show a "customizable map" of the user's privacy practice profile, giving a one-line summary of each current value. The map has nine groups: Company / who you are, Risk posture, People, DPA (data processing agreement) playbook, Privacy policy commitments, PIA (privacy impact assessment) house style, DSAR (data subject access request) process, Workflow and Integrations. Claude is then to ask: "What would you like to adjust? Pick a section, or describe the change in your own words."